A podcast network wants an agent that assembles show notes with its own search tools on Claude Haiku 5.5, gets planning help from Claude Opus 5.6, and is prompted once if it skips that help. The beta advisor tool covers the pairing: Haiku is the executor, Opus the advisor. This Python loop adds the reminder, called a nudge. `run_your_tools` is the application's dispatcher, returning one `tool_result` block per `tool_use` block.

```python
client = anthropic.Anthropic()
NUDGE_TURN, MAX_TURNS = 2, 10
NUDGE_TEXT = (
    "You have not consulted the advisor yet. If the task has a non-obvious "
    "design decision or a failure mode you haven't ruled out, call advisor "
    "now before committing to an approach."
)
tools = [
    {"type": "advisor_20260301", "name": "advisor", "model": "claude-opus-5-6"},
    # ... your other tools
]
messages = [{"role": "user", "content": "Draft show notes for this week's episode."}]
advisor_called = False

for turn in range(1, MAX_TURNS + 1):
    response = client.beta.messages.create(
        model="claude-haiku-5-5",
        max_tokens=4096,
        betas=["advisor-tool-2026-03-01"],
        tools=tools,
        messages=messages,
    )
    messages.append({"role": "assistant", "content": response.content})
    advisor_called = advisor_called or any(
        block.type == "server_tool_use" and block.name == "advisor"
        for block in response.content
    )
    if response.stop_reason == "pause_turn":
        continue
    if response.stop_reason != "tool_use":
        break
    results = run_your_tools(response.content)
    if results:
        messages.append({"role": "user", "content": results})
    if turn == NUDGE_TURN - 1 and not advisor_called:
        messages.append({"role": "user", "content": NUDGE_TEXT})
```

On `pause_turn` a server tool is pending, so the loop re-sends. Every stop reason besides `tool_use` and `pause_turn` ends the loop; a `max_tokens` stop needs separate handling. Omit the nudge if the system prompt asks for sparing advisor use.